Students using a physics tutoring app rarely sit still. While Claude's script is partway through calling the app's `fetch_lab_data` tool, a student types "can you use metric units?" and the app is about to bundle that line with the tool's output.

The app should store the line and send only the output. On the Claude Messages API, the `user` message can contain only `tool_result` blocks while any of three things is unfinished:

- a server tool call
- an MCP connector call
- a run of Claude's code through programmatic tool calling

The student's text goes out once a response leaves none of the three unfinished. An async tool call, which the application answers first with `status: "running"`, isn't on that list, and Claude can answer the user's next message while one runs. A late result of such a call is a `tool_result` block, so it can accompany the `fetch_lab_data` result.